A stale cost code in Claude Compliance API output often just means the session has been idle since the user edited it. For Claude Code or Cowork sessions on users' machines in eligible Claude Enterprise organizations, the `tags` object mirrors whatever was sent with the most recent retained Claude API call, and it updates after the next one. Watching the Activity Feed won't reveal the edit, since it doesn't record these changes. The way to stay current is repeated polling with overlapping `updated_at.gte` windows.